**Easing into a new Claude project**

Until you've seen a few results that match what you wanted, keep a new project on a short rein. In Claude Code Projects (public beta on the Pro, Max, Ultra, Team, and Enterprise plans), Claude starts a thread, a session running alongside others, for each task. The recommended way to hold it back early is to tell Claude two things: suggest threads first instead of launching them, and keep just a few running at once. Remove both requests after those first good results arrive.